# Worked example: signing out everyone in a Claude Enterprise organization

During a security incident, a team decides that every member must sign in again. The Admin API's sign-out endpoint, in beta for Claude Enterprise, takes one member per request, so this Python script loops over the member list. Its key carries `read:members` for listing and `write:members` for signing out, and the SDK sends the beta header.

```python
import anthropic

client = anthropic.Anthropic()

for user in client.organization.users.list():
    if user.role == "primary_owner":
        print(f"ask {user.email} to sign out from account settings")
        continue
    client.beta.organization.users.sign_out(user.id)
```

**The single skip.** No one in the organization can sign out its primary owner, by API or on the Members page. That person ends their own sessions in their claude.ai account settings. The check looks only at the role in this organization, so a member who is primary owner elsewhere goes through normally.

**No other roles are filtered.** Owners, `membership_admin` members, and members whose custom roles can manage owners are all valid targets for a `write:members` key.

**Without the skip,** that request would fail with 400 and this body:

```json
{
  "type": "error",
  "error": {
    "type": "invalid_request_error",
    "message": "...",
    "details": {
      "error_code": "cannot_sign_out_primary_owner"
    }
  },
  "request_id": "req_018EeWyXxfu5pfWkrYcMdjWG"
}
```

Handlers should branch on `error.details.error_code`, which holds the specific reason.

**Volume.** Sign-out has no rate limit of its own. Every call draws on the limit that Admin API endpoints share, so a large loop competes with the organization's other Admin API traffic. Going over it returns 429, and the `retry-after` header says when to try again. The script above leaves that handling out, and a production version needs it.